**Team ID or `wrkspc_` ID: which one is the Slack workspace?**

Two different things are called a workspace around the beta Claude Tag API for Claude Enterprise organizations. A value beginning with `wrkspc_` comes from Claude Platform and has nothing to do with Slack. What Slack's API labels the team ID, with a leading `T` (`E` in the case of an Enterprise Grid), is the one that the Claude Tag API calls Slack's own workspace ID. A leading `C` or `G` marks Slack's own channel ID instead.